A logistics company is building an agent that reconciles shipping manifests, and its platform team wants to run the agent's sandboxes on its own Kubernetes cluster. An engineer goes looking for a way to start and can't tell how to get in.

The option that fits is self-hosted Claude Managed Agents, where sandboxes can run on Kubernetes or Docker Compose. Access is requested through your Anthropic account team, so the engineer's first step is to contact that team.

It's worth checking first whether the company has been granted access already. Someone who belongs to a Claude Console organization that already has access should sign in to the Claude Console at https://platform.claude.com and switch to that organization. If none of the engineer's organizations has it, the request goes to the Anthropic account team.